**I've always assumed a Rivet upgrade is just reading the package release notes and bumping the version. Is that how the Zoom plugin approaches it?**

No, the release changes are only one of three things it has you check. The rivet-sdk skill in the Zoom plugin, a partner-built Claude plugin in anthropics/knowledge-work-plugins, says to treat an upgrade of Rivet (the `@zoom/rivet` package) as three parallel checks:

1. Release changes in the `@zoom/rivet` package itself.
2. Changes to the underlying Zoom API and event payloads.
3. Changes to the Marketplace app's config and scopes.

The second and third checks look outside the package, at what Zoom's API and events deliver and at how the app is set up in Marketplace. The skill pairs these checks with the plugin's standard SDK upgrade workflow.